Anthropic's AI-native SDLC playbook measures the use of parallel Claude Code sessions and subagents with both leading and lagging indicators. The leading ones are concurrent sessions per engineer while review quality holds, counted from the OpenTelemetry export, and the share of the day spent steering rather than waiting. The lagging one is changes merged per engineer per week, which the playbook says to read alongside the rework rate determined from PR history.